**Quiz: keep or drop the container ID? (Claude code execution tool)**

Each response in which Claude runs code with the Claude API code execution tool has a `container` object holding an `id` and an `expires_at` timestamp. Passing the ID in the top-level `container` request parameter reuses that container. Decide what to do in each case.

**Case 1.** A user goes to lunch and returns to the conversation after 50 minutes.

*Send the ID.* A container is checkpointed after about 5 minutes of inactivity, and a request with its ID restores it, provided the request falls within 30 days of the container's creation.

**Case 2.** A cleanup job deletes stored IDs as soon as `expires_at` passes.

*Fix the job.* That timestamp is a shorter rolling value and does not report the 30-day limit. Recording the creation time gives the application the real deadline.

**Case 3.** A response arrives with the stop reason `pause_turn`.

*Send the ID.* The API paused a long-running turn, and passing the response back as-is in a follow-up request lets Claude continue. Without that response's container ID, the follow-up runs in a new container and the files made earlier in the turn are lost.

**Case 4.** A team stores container IDs in one table for all of its workspaces.

*Keep them, and note the workspace.* A container is scoped to the workspace of the request, just as the Files API is.

**Case 5.** The stored ID is 35 days old.

*Drop it.* The container has expired, and referencing it returns an error. Omitting the `container` parameter creates a new one.